**Written persona reports from Claude**

A written report is a follow-up that Claude can produce after building an interactive customer persona artifact. Claude converts its analysis into a narrative document that spells out findings and implications, so leadership can read it asynchronously without exploring the artifact. The report can cover the behavioral segments Claude found, what each segment needs, the friction points in the customer journey, and specific recommendations for the product roadmap.